# Browser Security Checks for Zoom Cobrowse SDK Integrations

The partner-built Zoom plugin in Anthropic's knowledge-work-plugins GitHub repository is a Claude plugin for planning, building, and debugging Zoom integrations. Among its skills is one for the Cobrowse SDK, and that skill includes a short troubleshooting page titled "CORS and CSP" at `partner-built/zoom-plugin/skills/cobrowse-sdk/troubleshooting/cors-csp.md`.

Two browser mechanisms give the page its name. A Content Security Policy (CSP) is a set of rules by which a web page declares where it may load resources from. Cross-Origin Resource Sharing (CORS) governs whether a page served from one origin may access resources served from another.

For browser integrations, the Zoom plugin's page lists three checks:

1. **Allow required Zoom domains in CSP.** The site's policy has to permit the Zoom domains that the integration depends on.
2. **Avoid blocking SDK/script origins.** The origins that serve the SDK and its scripts must not be blocked.
3. **Validate iframe embedding and cross-origin constraints.** An iframe is a web page embedded inside another page, and the developer should confirm how embedding and cross-origin rules apply to the integration.

The troubleshooting page does not itself enumerate the domains or supply a sample policy. It ends by pointing the reader to two references, labeled "Get Started" and "Get Started (official)".